Operational decisions that depend on observed and forecast weather conditions are the stated purpose of one weather plugin in the Claude marketplace. That design claim comes from the plugin's own listing on claude.com, which names both observed conditions and forecast conditions as the basis for its outputs. The plugin in question is Vaisala Xweather, which also presents itself as serving analysis and planning.